Zero Data Retention (ZDR) for Claude Code, offered to qualified accounts on Claude for Enterprise, applies to requests that authenticate into a ZDR-enabled organization. Coverage therefore depends on how the developer signs in. A session started with a personal account falls outside ZDR, and so does a session that uses an API key from a different organization.